The Code Review Plugin, found in Anthropic's claude-plugins-official repository, assigns each issue in a pull request review a confidence score from 0 to 100 and by default filters out those below 80. Two tips in its README concern this mechanism. "Use confidence scores" says that issues scoring 80 or higher are usually correct. "Trust the filtering" says that the threshold prevents noise.